The documents server used by the Contract Reasoning skill in Anthropic's Claude for Healthcare plugin requires Node.js ≥ 22.13 on the PATH. It checks for Node.js when it starts and says plainly if Node.js is missing or too old. Beyond that requirement, the server runs with no install step at all. Installing the liteparse extractor becomes necessary only when the contract corpus contains scans or Office formats.